A failed call to `POST /v1/organizations/workspaces/{workspace_id}` (Update Workspace, Claude API) can carry a named code as well as an HTTP status. Status 409 pairs with `external_key_changed` and status 403 with `sandbox_egress_restricted`. Status 400 is shared by several codes, including `workspace_policy_violation`, `user_profile_not_found`, `key_profile_mismatch`, `external_key_validation_timed_out`, `external_key_validation_failed` and `access_transparency_required`. General HTTP errors remain possible too. The named code is read from `error.details.error_code` in the response body.